**Q: For Claude on Microsoft Foundry, do I send `Authorization: Bearer` like the direct Claude API curl example? And does the model name change?**

The Microsoft Foundry example for the beta Create a Message endpoint (Messages API) authenticates with an `api-key` header instead, and it still sends the version header:

```bash
-H 'anthropic-version: 2026-10-21' \
-H "api-key: $ANTHROPIC_FOUNDRY_API_KEY" \
```

The key comes from the variable `$ANTHROPIC_FOUNDRY_API_KEY` and appears with no `Bearer` prefix. The model name in the example is the same as in the direct Claude API example. The JSON body contains `"model": "claude-opus-5-5"`, without the `anthropic.` prefix that the Amazon Bedrock example puts on its model ID.